`/v1/agents`, `/v1/sessions`, and `/v1/environments` are the endpoints covered by the data handling terms for async tools in Claude Managed Agents. Async tools are a beta feature that lets the agent work while its tool calls run. Under those terms, the feature is not eligible for HIPAA, and it is not eligible for zero data retention (ZDR) except for self-hosted Managed Agents under Legacy ZDR.